**The `error` value of a `download_failed` state change**

`error` describes what went wrong in a `download_failed` state change produced by a browser toolset driver, the code that operates the browser for Claude in the Python or TypeScript SDK (beta). Fill it with a fixed phrase, such as "download failed", that you wrote ahead of time. Copying in the text of a caught exception is the mistake to avoid, because that text can include the file's path or the URL.